An id has to come from a tool before the commerce-agents merchant agent (GitHub repository anthropics/commerce-agents) can use it in a write. To stage a change, the listing or campaign id must be one a tool returned this session, and editing content additionally requires reading the listing with `get_listing`. To apply or discard a change through `apply_change` or `discard_change`, the change id must have come from staging or from `get_pending_changes`. These checks are the agent's gates, implemented in `merchant_agent/gates.py`.